The bill at a game studio jumped, and the lead developer suspects that someone switched to quicker responses on one of the models. The Claude API's Get Cost By Dimension endpoint can test that guess. `speeds[]` filters to the `fast` or `standard` inference mode, and `models[]` selects which models to include, with all models included by default. `group_by[]=model` and `group_by[]=speed` break out values per model and per mode.

```http
GET /v1/organizations/analytics/cost?starting_at=2026-09-01T00:00:00Z&speeds[]=fast&group_by[]=model&group_by[]=speed
anthropic-beta: analytics-usage-cost-2026-08-24
```

Rows are ranked by `amount`, highest first, so the model with the most fast-mode spend leads. The endpoint is in beta and accepts an API key with the `read:analytics` scope or an Admin API key. Requests from organizations with HIPAA readiness enabled fail with a 400 error.